**Q: I saw "bounce rate" under content marketing in Anthropic's performance-report skill. That's the email bounces figure again, isn't it?**

No, it is a different metric with the same name. Under content marketing, the marketing plugin's skill (in the knowledge-work-plugins repository) defines bounce rate as single-page sessions / total sessions, which tells you about content-audience fit and user experience (UX). The email version is bounces / emails sent. For return on investment, content ROI is revenue attributed / content production cost. The other content metrics the skill tracks are pageviews, unique visitors, average time on page, scroll depth, social shares, backlinks earned and lead generation, meaning leads attributed to content.